Files in Kwame's agent cache keep changing contents. His code turns each remote address directly into a folder name, so two Model Context Protocol (MCP) servers offering `skill://refunds/SKILL.md` write to the same location, and afterwards he cannot tell who supplied a file.

The MCP Skills Extension (SEP-2640, created 2026-04-23, Final status) covers this case for skills, the directories of agent instructions built around a `SKILL.md`. A skill URI is scoped to its server, so those two skills are unrelated. Any path at which a host (the application consuming skills) materializes skill content, whether a cache directory or a virtual mount, MUST encode the server identity as well as the `uri`.

Kwame adds his agent's identity for each server to the cache path. Same-URI skills from different servers then land at distinct paths, and the originating server is recoverable from the path itself.